Wei, a wedding photographer, thinks a lot about where pictures end up. To get his Claude account reinstated he took a selfie and then uploaded a photo of his driving license. Afterwards he wonders whether those images will sit with the verification company for good, and whether he needs to chase anyone about them.

In Claude's age verification, the provider, Yoti or Persona, deletes the user's selfie, document images and any biometric information after the user's age is checked. For Wei, that covers both the picture of his face and the picture of his license. A record of the check does remain with Anthropic, which keeps the result and details about it, and those details can include the method used.